The commands of a developer making a garden-irrigation planner keep reaching Anthropic's hosted service, although her own server is running on her laptop. Pasting in her Claude API key is her next idea, and it is the wrong key.

To aim the `ant` CLI at the Docker Compose development stack of self-hosted Claude Managed Agents, two variables are needed. `ANTHROPIC_BASE_URL` points at the local server, and `ANTHROPIC_API_KEY` holds the server API key from `.env`, not the Claude API key:

```bash
export ANTHROPIC_BASE_URL=http://127.0.0.1:8400
export ANTHROPIC_API_KEY=$(grep '^CMA_SERVER__API_KEY=' .env | cut -d= -f2)
```

These exports go in a second terminal, opened in the `compose` directory and kept for `ant`. Running `docker compose up` there would be a mistake: Compose passes both variables to the server, which then calls itself instead of the Claude API. All `docker compose` commands stay in her first terminal.